**When a resuming request no longer matches its token**

A resumption token restricts what the request that carries it may contain. Altering a block, a field, the user profile or a beta header beyond those limits causes a rejection, and even reordered keys can do it. Setting `max_tokens` too low has the same outcome. The token can be reused once the mismatch is fixed. Claude Platform's Resumable Messages beta reports this as a 400 error with `resumption_request_changed` in `error.details.error_code`.